**Can I use a Mythos model on Claude Platform on AWS for an agent that kicks off builds and keeps chatting while they run?**

Keeping a conversation going during a slow tool call is what async tools on the Messages API do, and on Claude Platform on AWS no Claude Mythos model supports them. Eleven other models do:

- Claude Fable 5.2, Claude Fable 5.1 and Claude Fable 5
- Claude Opus 5.6, Claude Opus 5.5, Claude Opus 5 and Claude Opus 4.8
- Claude Sonnet 5.6, Claude Sonnet 5.5 and Claude Sonnet 5
- Claude Haiku 5.5

If the agent needs a Mythos model, the Claude API supports async tools on Claude Mythos 5.2, Claude Mythos 5.1 and Claude Mythos 5.